**From repository checkout to pull request**

Getting from a production error to a reviewable fix follows a fixed order. First the repository is checked out, dependencies are installed and Claude is set up. Logs are analyzed next, the errors in them are processed, fixes are implemented, and a pull request is created at the end. Those five stages (setup, log analysis, error processing, fix implementation, pull request creation) make up the automated debugging GitHub Action described in the Claude with Amazon Bedrock course.